**Enumerating and removing user profiles from Go**

To remove a user profile, Anthropic's API expects DELETE /v1/user_profiles/{user_profile_id}. The matching beta method in the Anthropic Go SDK is `client.Beta.UserProfiles.Delete`, and what comes back is an `*anthropic.BetaDeletedUserProfile`. To see the profiles that exist, the request is GET /v1/user_profiles, made by the beta method `client.Beta.UserProfiles.List`, with results in a `*pagination.PageCursor[anthropic.BetaUserProfile]`.

```go
// listParams: anthropic.BetaUserProfileListParams
page, err := client.Beta.UserProfiles.List(ctx, listParams)

// body: anthropic.BetaUserProfileDeleteParams
deleted, err := client.Beta.UserProfiles.Delete(ctx, userProfileID, body)
```